**Q: I'm new to this plugin. When Claude for Financial Advisors calls its draft rebalance plan "tax-aware", what does that mean in practice?**

The `portfolio-rebalance-review` skill gives Claude specific rules. It rebalances in tax-advantaged accounts first, because trades there have no tax consequences. If the household has no such account, Claude says so explicitly in the plan and the memo rather than silently skipping the point. In taxable accounts, it avoids realizing large short-term gains and harvests available losses while rebalancing. The skill prefers directing pending contributions or cash to underweight positions over selling. Client restrictions are respected too, such as ESG screens, concentrated or legacy stock, and lockups.